`Duplicate plugin name "<name>" found in marketplace` and `Path contains "..": <path>` are both errors that `claude plugin validate` reports on a Claude Code marketplace file. The duplicate-name error means two entries share a name, and it's resolved by giving each plugin a unique `name`. The path error is listed under `plugins[N].source` and means the source path includes `..` segments; rewrite it relative to the marketplace root without them.